**Q: If I just want the words of a long article as plain text, `get_page_text` is the browser action to use in the Claude Messages API, yes?**

Yes. The browser toolset's `get_page_text` action returns the page's visible text content as plain text, and it prioritizes article content. It is suited to articles, documentation and other text-heavy pages.

Its input object, `BrowserGetPageTextInput`, has a single field: `tab_id`, an optional string or null. There is no query or target field. When `tab_id` is omitted, the action works on the active tab, so an empty input is enough:

```json
{}
```

The call appears as a `BrowserGetPageTextToolUseBlock` with `name: "get_page_text"` and `toolset_name: "browser"`.